**Q: A teammate mentioned a speed option for Messages, but I can't find it in my C# project. Where is it?**

Check which version of the Anthropic C# SDK your project references. Version 12.58.0, released on 2026-10-15, added the `speed` parameter to Messages. The same release added a companion field, `usage.speed`, which sits under `usage`. So there are two names to look for: `speed` is the parameter that you send, and `usage.speed` is the field that you read.

If your project is on 12.57.0 (2026-10-14) or anything older, it predates both additions, which would explain why you can't find them. Upgrading to 12.58.0 or a later release gives you the version of the SDK that includes them.